Dana, a dental hygienist who wants to move into health-tech sales, has two kinds of questions for Claude. Some are small: what does one particular employer sell, and is there a short sales course she could take? One is large: how does the whole field compare with her background, and where would she fit?

The Claude app has a feature for each kind. Web Search, which lets Claude look up current information online, is the one for quick, specific answers that ground a career plan, so it covers her small questions. She makes sure it is enabled; in the new Claude experience there is no toggle, and Claude searches the web when it helps. Her large question calls for more in-depth analysis, so she enables Research from the (+) menu in the chat bar and receives a thorough report with source citations.